After a vendor moves its MCP server to a new address, a dental-supply distributor's developer looks for a way to edit the URL on the credential that the restocking agent uses.

For workload authorization grants in Claude Managed Agents (beta, available by request), which let an agent call an MCP server as itself, the credential's `auth` fields are immutable. Changing one means replacing the credential. The `auth` object for the replacement looks like this:

```json
{
  "type": "wag",
  "mcp_server_url": "https://mcp.example.com/mcp",
  "scope": "tickets:read"
}
```

`type` is `wag`. `mcp_server_url` is the server's `https` URL as declared on the agent, so the two should match. `scope` and `aud_tenant` are optional, and the MCP server's documentation says which of them to set. The same replace-rather-than-edit rule applies to those two fields.